Tomás, an engineering manager, has watched his developers dismiss alert after alert from a scanner that flags any line resembling a dangerous pattern, even when the code is safe. He wants to know what an AI reviewer is said to do differently.

The README of anthropics/claude-code-security-review compares the Claude Code Security Reviewer, a GitHub Action that uses Claude to analyze code changes, with traditional SAST (static application security testing) tools. Two of the benefits it claims address his complaint. Under "Contextual Understanding", it says the tool "Understands code semantics and intent, not just patterns". Under "Lower False Positives", it says that "AI-powered analysis reduces noise by understanding when code is actually vulnerable".

The two claims are linked: a reviewer that grasps what code means and is meant to do can tell a real flaw from a lookalike. These are the project's own claims about its tool.